**`CwdChanged` and `DirectoryAdded`**

`CwdChanged` and `DirectoryAdded` are two hook events about working directories, both limited to the TypeScript Claude Agent SDK. The SDK runs a `CwdChanged` callback when the working directory changes during a session, for example to reload environment variables per directory. It runs a `DirectoryAdded` callback when a working directory is added during a session, for example to install dependencies for a repository added mid-session.